When faculty developers or a university IT team want Claude inside a custom application or an existing workflow, Anthropic says the Claude API, its application programming interface, gives them the access to integrate it. Course platforms, campus systems and a university's own research tools are the places Anthropic names for building AI in. Its higher education page lists this offering as the Claude Developer Platform.